`yieldbook_scenario` is the LSEG tool that the `/analyze-bond-rv` command in the LSEG Financial Analytics Plugin uses for stress testing. The command calls it with five parallel rate shifts, stated in basis points (bp): -100bp, -50bp, 0bp, +50bp and +100bp. For every one of these scenarios, Claude extracts the bond's price change and its P&L (profit and loss). This is step 5 of the command's workflow.